Spring.new is a platform on which business users build applications from natural language prompts, using Claude on Google Cloud's Vertex AI. Organizations that use it report time savings on internal tool development. According to Anthropic's customer story, projects that previously required three-person teams working two months are now completed by business users in 1-2 hours.